Fast mode is available for Claude Opus 5.5, the legacy Opus model with the Claude API ID `claude-opus-5-5`. It delivers faster output from that model, and it is charged at premium pricing. The $4 input and $20 output rates per million tokens are the base prices of Claude Opus 5.5, so a budget that includes fast mode should allow for the premium.